Questions such as how to connect an ad account to Adspirer, what its plans cost, which platforms and AI clients it supports, or what its quota and tool-call limits are concern Adspirer as a product. So do questions about its capabilities, security and troubleshooting. In the Adspirer Search Ads plugin for Claude, all of these are answered by the `adspirer-search-docs` skill.